The self-improvement loops shown in the webinar "How Warp builds self improving agents on Claude" are built on skills. Skills serve as the substrate, the underlying layer, through which agents capture, review, and learn from human feedback. In Warp's design as the webinar page describes it, agents study a team's corrections and rewrite their own skills to perform better the next time.